Token usage on Tobias's Messages API dashboard jumped to a multiple of its old level overnight, though traffic was flat. His query added up the usage attributes on every span in each trace, and an organization admin had just added a Console telemetry destination, which delivers the Claude API's own OpenTelemetry spans.

The cause is repeated reporting. For one request, the Claude SDK's CLIENT span, the API's SERVER span, and the `anthropic.model_request` spans beneath it all report the same usage. Tobias needs a single source per request: sum the SERVER spans or sum their `anthropic.model_request` children, never both, and never on top of the CLIENT span. When context compaction ran, he adds the `anthropic.compaction` spans, which carry their own usage.

These spans are in beta, and API spans come from the Claude API only. Span totals are unsuitable for billing; the Usage and Cost API handles accounting.